Lena, a backend developer, works in Claude Desktop's Code sessions under a company rule that limits which directories Claude may touch. Two things bothered her: Claude could not reopen very long command output it had saved, and she worried about closing her laptop during work on a remote server.

Claude Desktop v6.6395.0 (2026-11-17) changed the managed key behind that rule, `allowedWorkspaceFolders`, in both areas. In local Code sessions, the Read tool could open a long tool result that its own session had saved, even outside the listed folders.

Over SSH to Linux and Mac hosts, file work in the folders that a session started with went on while the app was away. Administrators had a consequence to note: a tighter folder list reached a running SSH session only when the app was back.